Handling only the first action in an assistant turn is a bug in a Claude API desktop agent. Claude Sonnet 5.6, like other models that use this tool, may request a click, some typing and a screenshot together. The application's next `user` message needs one `tool_result` per call, not one for the batch, and `"toolset_name": "computer"` has to appear on each of them rather than only on the first. These are the reply rules of the computer toolset, `computer_toolset_20260801`.